Transaction Ledger is the TRES Finance report with the type identifier `BASIC_RAW_TRANSACTIONS`. For its raw_data tab, the tres-report-analyzer playbook in the TRES Finance plugin for Claude Code tells Claude to state the total transaction count and date range and to give a classification breakdown (trade, transfer, fee, deposit, withdrawal, etc.). Further items are the top 5 transactions by fiat value, a count of internal vs. external transactions, and volume by day or week to spot unusual spikes. Any unclassified transactions are to be both counted and listed.